Finished video, images and audio can be produced from a brief plus assets that a user already has: that is the claim made for a set of Claude-powered agents on the Claude Marketplace. The same listing adds that the platform offers leading creative models in one place. These agents belong to OpenArt, an AI video agent platform.